A teaching assistant named Hye-jin is reviewing an agent that a student wrote for the anthropics/agent-sdk-workshop repository. The student explained the idea well but never said how to start the thing, and Hye-jin has been opening files at random, hunting for an entry point.

The repository's README template for new agents, kept in `extend/_template`, settles this under its "How to run" heading. An agent documented with that template is run with one command:

```bash
./workshop breakout <name>
```

Here `<name>` is a placeholder for the agent's name. If the student's agent is called `library-desk`, the command becomes:

```bash
./workshop breakout library-desk
```

Hye-jin asks the student to put that filled-in line under "How to run", so the next reviewer can copy it directly.